**Which workspaces does a failed bucket affect?**

A storage event from Claude API organization webhooks (beta) names the customer-owned storage bucket but not the workspaces that use it, so you work those out yourself. Request your workspace list from the Admin API, passing `include_default=true` and sending `anthropic-beta: efs-2026-10-01`. An affected workspace is one where the bucket's ID turns up in an `external_storage_id` field under `inference_data_privacy`.